When a team building on Claude Platform cannot yet tell which Claude model suits its workload, there is a default to begin with. That model is positioned for complex projects such as agentic coding that runs for a long time and knowledge work. A million input tokens cost $4 on it, and a million output tokens cost $20. It is Claude Opus 5.6, selected in a request with the ID `claude-opus-5-6`.